The first check ever written for a Claude-powered shipping address parser asked whether the output was valid JSON. It always passes. A second check, whether the address fields are correct, came later and is the one that decides releases, yet the report keeps leading with the JSON result.

In the `/claude-api build-eval` layout, metric ids and labels are declared in the `metrics` list in `.claude/hillclimb/<flow>/_state.json`, and the order of that list selects the headline metric. The headline is the first entry with `kind: "binary"`, or the first entry overall when none is binary. The Summary tab, the lite report, the trajectory file and `--verify` all follow it.

The developer should move the correctness metric to the top. If correctness is not binary while the JSON check is, the check still wins as the first binary entry.